Four situations cover every control that claude.ai Security posture evaluates against Anthropic's recommendations. Meeting the recommended value, or holding a Completed or Accepted risk attestation (a person's statement) that is in effect, yields `passed`. Missing the recommended value, or being attested as `control_failed`, yields `failed`. A manual control, one that a person decides, shows `not_attested` while it lacks an attestation in effect. Controls that are information-only, inapplicable or unreadable go unrated as `descriptive`, and attesting to them does not change that.